Revoking an agent proxy key for a self-hosted Claude Code runner pool can be done with the key's unique identifier, and the Compliance API feed (`GET /v1/compliance/activities`) records that identifier when the key is minted. The `claude_code_runner_pool_proxy_key_minted` activity names the pool in `runner_pool_id`, such as "ccpool_01HX...", and may give the expiry as a date-time in the optional `expires_at` field. The identifier usable for revocation, the key's JWT `jti` claim, is the activity's `jti` field.